**Restarted self-hosted Claude Managed Agents with `docker compose up` from the terminal I use for `ant`. Now the server seems to be calling itself. Why?**

That terminal has `ANTHROPIC_BASE_URL` and `ANTHROPIC_API_KEY` pointed at your self-hosted server. Docker Compose passes those variables on to the server, so the server calls itself instead of the Claude API.

One fix is two terminals, one for `docker compose` and one for `ant`. The other is to strip the variables from each Compose command, so that your shell's values don't reach the server:

```bash
env -u ANTHROPIC_BASE_URL -u ANTHROPIC_API_KEY -u ANTHROPIC_AUTH_TOKEN \
  docker compose up --build -d
```

Put the same `env -u` prefix, with all three variables, in front of every `docker compose` command you run from such a shell.